**Q: Why does the commercial-legal plugin treat non-lawyers differently at all? It feels like a legal disclaimer to me.**

The cold-start-interview skill in anthropics/claude-for-legal answers that directly: "This isn't a disclaimer." Its non-lawyer mode frames outputs as research and pauses before steps with legal consequences. The skill explains the mode as the plugin knowing the difference between two things. One is what it is good at: research, organization, structure. The other is licensed legal judgment about your specific situation, which it says a tool can't give you. The skill adds a cost argument: "A few hours of a lawyer's time at the right moment is usually cheaper than the mistake."